Memory stores (public beta, text documents that persist across sessions) can be attached to a Claude Managed Agents session in groups of up to 8. Several stores make sense when parts of memory have different owners or lifecycles. This Python `resources` value pairs a shared reference store with a per-user store:

```python
resources=[
    {"type": "memory_store", "memory_store_id": reference_store.id, "access": "read_only"},
    {"type": "memory_store", "memory_store_id": user_store.id, "access": "read_write"},
]
```

Another pattern gives each end-user, team or project its own store under a single shared agent config.